A helpdesk supervisor at a publishing house gets an alert each time someone exports data from Claude. Many turn out to be an editor grabbing only their own material, and he would like to sort those into a separate queue.

In the Compliance API activity feed (`GET /v1/compliance/activities`), the `org_data_export_started` and `org_data_export_accessed` activities have an optional `scope` field describing the breadth of the export. It reads `member_own_data` when the export holds nothing but the requesting member's own data, which is exactly the case he wants to route elsewhere.

A missing `scope` needs care. The field is absent on every other export, and it is also absent on records written before the field was introduced. An older record without `scope` therefore does not reveal how broad that export was, so his rule should match on `member_own_data` explicitly.